# Reading the `egress` block of a self-hosted Claude Managed Agents install

Self-hosted Claude Managed Agents runs on Kubernetes from two Helm charts. `cma-server` runs the servers, and `cma-sandboxes` runs a dispatcher that gives each session its own sandbox pod. The `egress` block in `cma-values.yaml`, the sandboxes chart's values file, controls the network that those pods see.

```yaml
egress:
  mode: publicInternet
  clusterCIDRs:
    - 203.0.113.10/32
  cmaServer:
    pods:
      namespace: cma-server
      matchLabels:
        anthropic.com/role: server
    port: 8400
```

**`mode`** has three values. `closed`, the default, gives a sandbox your servers and the dispatcher, with no DNS server. `publicInternet` adds a DNS server and the public internet. `gateway` allows your servers, the dispatcher and, through the egress gateway, the hosts that you list. A prompt injection can make an agent send data to any address within its sandbox's reach, so the right mode is the narrowest one in which the agent's commands still work.

**`clusterCIDRs`** lists cluster addresses to block in a `publicInternet` install. Four private ranges need no entry because the chart blocks them itself: `10.0.0.0/8`, `172.16.0.0/12`, `192.168.0.0/16` and `100.64.0.0/10`. The cluster's API endpoint usually has a public address, so it belongs in the list, shown above as `203.0.113.10/32`. Any pod, service or node range that falls outside the four private ranges belongs there too.

**`cmaServer`** opens the path to your servers. It names the pods in the namespace `cma-server` that carry the label `anthropic.com/role: server`, on port 8400.

The mode governs only traffic that the sandbox itself sends. Model calls and connections to MCP servers come from your server, so both work even in `closed` mode, and an agent can still send data out through them.